`enrichr_analysis` and `suggest_libraries` are the two tools named on one plugin's listing in the Claude marketplace. They belong to a Model Context Protocol (MCP) server whose purpose is gene set enrichment analysis through the Enrichr API, with multi-library support. Tianqi Tang made that server, and its name is Enrichr MCP Server.